**AssemblyAI setup for Zoom RTMS: which package, which calls?**

The AssemblyAI example in the RTMS skill of the Zoom plugin (anthropics/knowledge-work-plugins) uses the `assemblyai` package. It builds a client from the `ASSEMBLYAI_API_KEY` environment variable, creates a real-time transcriber with a sample rate of 16000, and connects it:

```javascript
import { AssemblyAI } from "assemblyai";

const aai = new AssemblyAI({ apiKey: process.env.ASSEMBLYAI_API_KEY });

const transcriber = aai.realtime.createService({
  sampleRate: 16000,
});

transcriber.connect();
```

The AssemblyAI option takes the literal value `16000`, whereas the `@zoom/rtms` client in the same example asks for 16kHz audio with the code `sampleRate: 1` in `setAudioParams`. The transcriber is created and connected inside the RTMS webhook handler.